**Q: My plugin is in `artifactsDesignSystemPlugins` and the marketplace tracks our main branch, yet Claude Desktop on 3P never offers it as a design system. Why?**

A branch name does not pin the marketplace. Claude Desktop on 3P offers a listed plugin only when its marketplace is added to Plugin marketplaces and pinned there. What counts as pinned depends on the marketplace type:

- A Git marketplace needs a full commit SHA as its `ref`.
- A `url` marketplace needs `manifestSha256`, plus the archive's `sha256` in its `marketplace.json`. The exception is a marketplace served from your gateway's or bootstrap server's origin.

Replace the branch with a full commit SHA. Also check where the plugin lives: a plugin kept in another repository is never offered.